**What is the Centre for Population Genomics, and who runs it with Garvan?**

The Centre for Population Genomics is a joint initiative of the Garvan Institute of Medical Research and the Murdoch Children's Research Institute. Professor Daniel MacArthur, who works there, told Anthropic that the Centre concentrates on ways genomics can improve medicine, and particularly on how these technologies can be implemented equitably across different populations. Among its projects he named a partnership with underrepresented communities across Australia, intended to make sure those communities are represented in future genomic resources. He also said the Centre has a really strong focus on improving the diagnosis of genetic disorders.